**Member `input` in a streamed browser use response**

The `input` of a browser use member call holds its arguments, such as those for a `navigate` or `type` call. When a Messages API response is streamed, `browser_toolset_20260801` delivers that `input` whole, in one complete `input_json_delta`. There is no incremental streaming of a member's arguments, so a handler never sees a fragment followed by the remainder. This holds for every member of the toolset.